An events agency has finished a trade show and wants its exhibitor-briefing plugin gone. The developer also hoped to prune just one bad build from a different plugin.

The Claude Enterprise Plugins API handles the first job with `DELETE /v1/organizations/plugins/{plugin_id}`, which needs the `write:plugins` scope. For a plugin in a `manual` marketplace, it permanently removes the plugin, every version and their files. In the Python SDK:

```python
client = anthropic.Anthropic()

deleted_plugin = client.organization.plugins.delete("plugin_01Hq3vX8kZcN2mB7pR4tY9wL")

print(f"plugin_id: {deleted_plugin.plugin_id}")
```

The response:

```json
{
  "type": "plugin_deleted",
  "plugin_id": "plugin_01Hq3vX8kZcN2mB7pR4tY9wL",
  "id": "plugin_01Hq3vX8kZcN2mB7pR4tY9wL"
}
```

Deletion cannot be undone. The second job is not possible, because a single version cannot be deleted; deleting that other plugin would take all of its versions with it.